**What does Claude's token counting cost, and how often can I call it?**

*Thinking of counting every request before sending. Will that run up a bill?*

There is no charge for the token counting endpoint (`messages/count_tokens`). The constraint is throughput: calls are rate limited in requests per minute (RPM), and the ceiling follows your usage tier.

| Usage tier | Token counting RPM |
| --- | --- |
| Start | 5,000 |
| Build | 10,000 |
| Scale | 20,000 |

A Build tier account, for instance, can make up to 10,000 counting calls each minute for free. Should your traffic need more than your tier allows, you can request higher limits.